**Decision guide: does an application call for structured outputs, and in which mode?**

Structured outputs is the Claude Developer Platform feature that makes a response follow a structure the developer defines. Three questions help in deciding whether and how to use it.

**1. Is formatting accuracy critical?** Anthropic notes that one data-formatting error in a production application or agent can cause cascading failures. It names three cases where accuracy is critical:

- Data extraction, when downstream systems rely on error-free, consistent formats.
- Multi-agent architectures, where a performant, stable experience depends on consistent communication between agents.
- Complex search tools, where multiple search fields must be filled in accurately and conform to specific patterns.

An application that resembles one of these fits the feature's stated purpose. On the cost side, Anthropic says the guarantee of an exact structural match has no impact on model performance.

**2. Is the structure a JSON schema or a tool definition?** The feature has two modes. For JSON, provide the schema definition in the API request. For tools, define the tool specifications, and the output conforms to those definitions automatically.

**3. Which model and platform will run it?** Anthropic's update of February 4, 2026 declared structured outputs generally available (GA) for Claude Sonnet 4.5, Claude Opus 4.5 and Claude Haiku 4.5, both natively on the Claude Developer Platform and in Amazon Bedrock. Teams with elaborate schemas should note that the GA release added support for more complex schemas. Anthropic points developers to its documentation for supported JSON schema types, implementation examples and best practices.